An event planning company's admin panel shows "Nothing was removed" whenever a removal call fails. A coordinator saw that banner after a 503, then found that some of the project's contents were gone.

The banner claimed too much. In Anthropic's Compliance API, the project delete (`DELETE /v1/compliance/apps/projects/{project_id}`) and the file delete (`DELETE /v1/compliance/apps/chats/files/{claude_file_id}`) for the new projects experience can return a 503 with no error code. That response means the delete might have run in part or in full.

The panel should treat it like a timeout: mark the outcome as unknown and retry the delete. It first needs to check `error.details.error_code`, because this reading applies only when no code is present. A 503 with `organization_data_location_unknown`, or with `deletion_not_run` plus `x-should-retry: false`, is a different case and is excluded from ordinary retrying.